Ingrid works on a desktop product that embeds Claude Code inside it. She would like her app to enable one of the policy plugin's options on its own, but she also needs to know what happens when a customer's administrator has configured Claude Code differently.

Claude Code 2.1.328 covers both questions. Apps that embed Claude Code can now switch on the policy plugin's `allowManagedModsOnly` option themselves. That power has a limit: managed settings put in place by an admin still take precedence. Ingrid can turn `allowManagedModsOnly` on from her app, and wherever an administrator's managed settings say otherwise, the administrator's choice is the one Claude Code follows.